Someone who sends a colleague a session link and then keeps working in that session is still writing in view of that colleague. Messages added after the link went out are readable by recipients for as long as sharing stays on. In Claude Code, this applies to shared cloud and Remote Control sessions, and switching visibility back to **Private** ends it.